**Hearing about failures before the tickets arrive**

Lena is on call for workplace tools at a hotel chain. She learns that Claude failed in Outlook only when someone files a ticket saying "it stopped working". She wants an alert that says what broke and at what point.

Office agents record this on the `agent.query` span, the root record of each user turn, when traces go to a custom OpenTelemetry collector. That export is available to Claude Enterprise organizations and to direct provider deployments (Amazon Bedrock, Google Vertex AI or a gateway). Two attributes are present on failure:

- `error.name` holds the exception class name.
- `agent.query_phase` holds the phase at which the query failed.

Lena alerts on `agent.query` spans that contain `error.name`, and she groups them by `agent.query_phase` to see where failures cluster. The alert has to be built from traces, because metrics aren't sent to custom collectors.